Freelance marketer Ines looks after Facebook ads for a dental clinic, a bakery and a bike shop. Small chores eat her afternoons: seeing which campaigns exist, changing an ad set, tidying an audience, or confirming that a client's account is set up as expected. Each one means opening Meta's ad dashboard again.

Lena, by Extuitive, is a plugin in the Claude marketplace that moves these operations into a conversation. Its listing says users can list and update Meta campaigns, ad sets and ads, manage audiences, and check ad identities and account setup "without opening Ads Manager." Ines can ask for the bike shop's campaigns, update one of its ad sets, and check the bakery's ad identities from the same chat. One sample request in the listing shows such an update: "Pause the ad sets with CPA above $40," where CPA is cost per acquisition.